**Fixing the Filesystem Server to one release in Claude Desktop**

To control which release of the MCP (Model Context Protocol) Filesystem Server Claude Desktop runs, append an exact version to the package name in `claude_desktop_config.json`. This should always be done:

```json
"@modelcontextprotocol/server-filesystem@2.4.1"
```

The package's dependencies are not fixed by this version pin, which applies to the package itself. The current version number is listed on the npm page for `@modelcontextprotocol/server-filesystem`, and the release of a security fix is the signal to move the pin forward.